**Q: Before I bother applying for the Salesforce in Claude beta, is there a requirement on the Salesforce side? I'm not sure which edition we're on.**

Yes, check your edition first. An organization needs access to the latest Sales Cloud enterprise edition to be eligible for the beta of Salesforce in Claude, the plugin built by Salesforce that brings Salesforce data and workflows into Claude.

Having that edition makes you eligible, but it doesn't grant access by itself. You also need a paid Claude plan (any paid plan qualifies), and Salesforce must approve your organization through its beta sign-up. Since a Salesforce admin is the one who requests access through AgentExchange, that person is a sensible first contact for confirming your edition.